To bring agentic workflows into community management, Warp uses a social listening bot. That bot, together with the company's agent for reviewing pull requests (its PR review agent), is demonstrated live in an on-demand webinar presented with Anthropic's Applied AI team. The webinar where both demos appear is called "How Warp builds self improving agents on Claude".